While adding backup-model retries to a recipe assistant, a PHP developer copies two class names into her file and guesses at the imports, trying the root `Anthropic` namespace where `Client` lives. PHP cannot find either class there.

In the Anthropic PHP SDK, both classes for client-side refusal fallbacks live in `Anthropic\Lib\Middleware`. `RefusalFallbackMiddleware` retries refused `->beta->messages` calls to Claude on a fallback model, for providers without server-side fallback support. `BetaFallbackState` is the object created once per conversation and passed under the `fallbackState` key of `requestOptions`.

```php
use Anthropic\Lib\Middleware\BetaFallbackState;
use Anthropic\Lib\Middleware\RefusalFallbackMiddleware;

$middleware = new RefusalFallbackMiddleware([['model' => 'claude-opus-4-8']]);
$state = new BetaFallbackState();
```

She gives the client `requestOptions: ['middleware' => [$middleware]]` and writes the fallback model using her provider's own model ID.